An IT contractor named Tomasz is scripting an office expansion. His script must see which conference rooms exist, open one room's details, add new rooms, edit them and retire old ones. He wants one permission per task.

The `granular-scopes.md` reference in the partner-built Zoom plugin, part of Anthropic's knowledge-work-plugins repository, pairs each core Zoom Room API endpoint with a granular OAuth scope, the permission string for that endpoint:

| Endpoint | Scope |
|---|---|
| List Zoom Rooms | `zoom_rooms:read:list_rooms` |
| Get Zoom Room profile | `zoom_rooms:read:room` |
| Add a Zoom Room | `zoom_rooms:write:room` |
| Update a Zoom Room profile | `zoom_rooms:update:room` |
| Delete a Zoom Room | `zoom_rooms:delete:room` |

Each of the five is listed in an `:admin` and a `:master` form, so adding a room appears as both `zoom_rooms:write:room:admin` and `zoom_rooms:write:room:master`. Listing rooms and reading one room's profile have different read scopes, so Tomasz notes both.